**Sandboxed commands can't read SSH or cloud logins**

If a command in a Claude Desktop Code session loses access to saved SSH or cloud logins, check whether Claude Code's own settings have the sandbox turned on. Under that condition, v19.28495.1 of 2026-12-15 took away sandboxed commands' ability to read those logins. Access is restored folder by folder. Open `~/.claude/settings.json` on whichever machine runs the session, and list every folder that the commands need under `sandbox.filesystem.allowRead`.